The team behind a code review agent computes its request settings afresh at every step of a long tool loop. Now they want to send only the new messages each turn, and they need to know which settings to freeze.

Message threads (beta header `message-threads-2026-08-12`) on the Claude Messages API fit this loop: the server briefly holds the conversation, and later requests carry only what is new. A thread has fixed fields, which must hold the same value on every request:

- `model`
- `tool_choice`
- `thinking`
- `mcp_servers`, except each server's authorization token
- `context_management`
- `output_config`
- the `skills` in `container`
- top-level `cache_control`
- the set of `anthropic-beta` values

The review agent should compute these once, when it creates the thread, and reuse them on each continue request. A change returns a 400 `thread_fingerprint_mismatch`.